# Code review: moving a Claude Code GitHub Actions step behind a gateway

A pull request is meant to send Claude Code GitHub Actions traffic through the company's LLM gateway, a proxy between Claude Code and the model provider. This gateway reads bearer tokens. The submitted step:

```yaml
steps:
  - uses: anthropics/claude-code-action@v1
    with:
      anthropic_api_key: ${{ secrets.OLD_API_KEY }}
    env:
      ANTHROPIC_BASE_URL: https://llm-gateway.example.com
      ANTHROPIC_API_KEY: ${{ secrets.GATEWAY_API_KEY }}
```

**Comment 1: the `env` block is the right place.** The action picks up `ANTHROPIC_BASE_URL`, `ANTHROPIC_API_KEY`, and `ANTHROPIC_CUSTOM_HEADERS` from environment variables, so the base URL and credential belong in `env` on this step.

**Comment 2: delete `anthropic_api_key`.** That input overrides the `ANTHROPIC_API_KEY` variable, so the old key would win over the gateway key. It is the only input here, so the `with` key has to go along with it.

**Comment 3: these two variables suit a different kind of gateway.** A base URL plus `ANTHROPIC_API_KEY` is the complete setup for a gateway that expects the `x-api-key` header. Ours reads `Authorization`, and Claude Code fills that header from `ANTHROPIC_AUTH_TOKEN`. Add that variable with the same gateway key.

**Comment 4: don't swap one variable for the other.** `ANTHROPIC_API_KEY` has to remain even on a bearer-token gateway. Before it launches Claude Code, the action runs a credential check, and that variable is what passes it.

The approved version:

```yaml
steps:
  - uses: anthropics/claude-code-action@v1
    env:
      ANTHROPIC_BASE_URL: https://llm-gateway.example.com
      ANTHROPIC_API_KEY: ${{ secrets.GATEWAY_API_KEY }}
      ANTHROPIC_AUTH_TOKEN: ${{ secrets.GATEWAY_API_KEY }}
```